**Why IdP-controlled MCP access is not on automatically**

Installing a Model Context Protocol (MCP) client does not by itself route server access through the company's identity provider. MCP extensions are never active by default, and they have to be opted into. Clients also differ in whether they support this one. Beyond the application, the organization's IT team typically has to provide client-level support. All three conditions apply to Enterprise-Managed Authorization (`io.modelcontextprotocol/enterprise-managed-authorization`).